**How to set up project tags in Claude Enterprise**

Project tags, a beta feature of Claude Enterprise announced on November 6, 2026, group the spend of Claude projects by a code that the organization chooses. These steps assume the feature is on for the organization.

1. **Create the tag.** This step belongs to an Owner, who creates the tag in Organization settings.

2. **Set a value on each project.** Anyone who can edit a project can set the tag's value for that project, so this step does not have to wait for an Owner.

3. **Do both before the work begins.** Spend from before a tag was set is not tagged, and Anthropic advises setting tags before the work starts.

4. **Keep the work inside the project.** Chat and Cowork in a project are covered by its tags. Work done outside a project is not tagged.

5. **Connect Claude Code if the team uses it.** Claude Code in the terminal or on desktop is covered only after one more step: the project ID has to be added to `settings.json` as `attributionProject`.

6. **Read the results.** Open Usage > Spend by project, where spend groups by tag.

If the grouped total for a tag looks lower than expected, steps 3 through 5 are places to check. The value may have been set after some of the spend occurred, some of the work may have happened outside the project, or `attributionProject` may be missing from `settings.json` for Claude Code in the terminal or on desktop.